**From experience, if I resume a Claude Code session and Claude calls an MCP tool right away, the call fails instantly because the server isn't connected yet. Is that still how it works?**

That was the behavior before v2.1.284, when such a call failed at once. In v2.1.284 and later, Claude Code waits.

Right after you resume a session, an MCP server can still be on its first connection attempt at the moment Claude calls one of its tools. Claude Code now waits for the server in that situation. It returns `No such tool available` only if the tool still isn't available when the wait ends. Should calls to that server keep failing, run `/mcp` to check the server's status and reconnect it if it failed.